An IT administrator, Piet, supports a team with a mix of Macs, Linux workstations and Windows laptops. He must connect the same in-house tool server to everyone's Claude app, and on the first machine he can't find any settings file to edit.

Claude for Desktop reads its Model Context Protocol (MCP) servers from `claude_desktop_config.json`, whose location depends on the operating system:

- macOS: `~/Library/Application Support/Claude/claude_desktop_config.json`
- Linux: `~/.config/Claude/claude_desktop_config.json`
- Windows: `$env:AppData\Claude\claude_desktop_config.json`

The file may not exist yet, and in that case Piet has to create it. Any text editor will do. With VS Code installed on a Mac, this command opens it, with the space in the path escaped:

```bash
code ~/Library/Application\ Support/Claude/claude_desktop_config.json
```

The servers then go under the file's `mcpServers` key.